# Code review: a `tools` array for the Claude beta Messages API

**Submitted**

```json
[
  {"type": "tool_search_tool_regex_20251119", "name": "tool_search_tool_regex_20251119"},
  {"type": "mcp_toolset", "default_config": {"defer_loading": true}},
  {"type": "wait_20261101", "name": "wait", "max_wait_seconds": 172800}
]
```

The author's description adds that the third entry is appended only after a job starts running.

**Comment 1: tool search name.** The date suffix belongs in `type` alone. The regex variant is always named `tool_search_tool_regex`, and its `type` may be `tool_search_tool_regex_20251119` or `tool_search_tool_regex`. The other variant follows the same pattern: it is named `tool_search_tool_bm25`, with `tool_search_tool_bm25_20251119` or `tool_search_tool_bm25` as its `type`. Either one can also carry `strict`, `defer_loading`, `cache_control` and `allowed_callers`, whose values are `"direct"`, `"code_execution_20250825"`, `"code_execution_20260120"` and `"code_execution_20260521"`.

**Comment 2: missing server.** An `mcp_toolset` sets enabled status and `defer_loading` for the tools of one MCP server, with optional per-tool overrides. It needs `mcp_server_name`, between 1 and 255 characters long.

**Comment 3: wait limit.** The model calls `wait` when it is idle until a running tool call has a result. `max_wait_seconds` tops out at 86400 and starts at 1. The API passes the limit on to the model without enforcing it, so our own timer has to end the wait.

**Comment 4: late declaration.** Include the wait tool from request one, which keeps `tools` constant. A request must have it once `messages` holds a `tool_result` with `status` `running`, or a later result for that call.

**Revised**

```json
[
  {"type": "tool_search_tool_regex_20251119", "name": "tool_search_tool_regex"},
  {"type": "mcp_toolset", "mcp_server_name": "builds", "default_config": {"defer_loading": true}},
  {"type": "wait_20261101", "name": "wait", "max_wait_seconds": 3600}
]
```